An inside sales specialist sees a message from a familiar buyer and has a feeling she handled something similar recently. She needs a way to tell a new request from a changed version of an old one. The customer-inquiry-intake skill in Anthropic's Claude for Manufacturing plugin lists signals worth checking to see whether a request for quotation (RFQ) revises an earlier one:

- The customer's own reference reappears.
- The same part and customer turn up within a short window.
- A filename or subject line contains "revised," "updated," or "rev 2".

When an RFQ is a revision, the skill tells Claude to link it to the earlier one by setting `supersedes_rfq`, not to create a duplicate. An unnoticed revision can lead a plant to quote the same job twice against different requirements and send both quotes.